To keep her requests small, a developer at a bike-rental startup planned to send Claude only the newest item after running a function: the output, with nothing before it. The customer's question and Claude's own request for the call would be left behind.

A follow-up request in the Claude API can't be trimmed that way. When it returns a function's output, it must include the complete conversation history plus the new result. After one tool call, her `messages` list holds three entries in this order:

1. The original user message with the customer's question.
2. The assistant message containing the tool use block, in which Claude asked for the call.
3. The user message containing the tool result block, which reports the output.

She passes all three, along with the tool schema in `tools`, and Claude replies with a final message that uses the result.